`--stop-timeout 60` is the `docker run` setting for a containerized self-hosted worker in Claude Managed Agents (beta), and a Python worker needs `--stop-timeout 210`. The flag replaces Docker's default, which sends SIGKILL 10 seconds after the stop signal.

```bash
docker run --stop-timeout 60 <worker-image>
docker run --stop-timeout 210 <python-worker-image>
```

If an orchestrator manages the worker, set its termination grace period to the same number of seconds instead.